A system prompt for a car-park app needs to mention the space-finding function by name, yet the Java developer never typed a name, a JSON description of the arguments or any parsing code. She wants to know what was filled in for her.

She is using the tool runner (beta) in the Claude API's Java SDK, where a tool is a `BetaRunnableTool` pairing an input class with a function that runs when Claude calls it. Three things are derived from the class: the JSON schema, the input parsing, and the tool name, which is the class name in snake case.

```java
@JsonClassDescription("Find free spaces on a level")
static class FindSpaces {
    @JsonPropertyDescription("Level name")
    public String level;
}
```

This class gives a tool named `find_spaces`, so that is the name her prompt should use. The SDK also marks the tool with `strict: true`, the setting for strict tool use.